**Disable, Clear authentication and Reconnect in Claude Code's `/mcp` menu**

**Disable** and **Clear authentication**, chosen from a server's menu in `/mcp`, also discard that server's entry in the discovery cache, the store of MCP tool lists saved from earlier sessions (Claude Code v2.1.221 or later). **Reconnect** depends on the server's state. On a connected or failed server it discards the entry too; on a `cached` server it connects immediately and keeps the entry. After a discard, the next connection fetches the tool list from the server instead of the cache.